**Getting a 400 after adding `event_deltas[]=agent.tool_use` to my Managed Agents stream. Can't tool calls be previewed too?**

No. The `event_deltas[]` query parameter, which turns on live previews in Claude Managed Agents, accepts exactly two values: `agent.message` and `agent.thinking`. Any other value returns a 400, and so does a request carrying more than 100 values. To preview both supported types, repeat the parameter once per type:

```
GET /v1/sessions/{id}/events/stream?event_deltas[]=agent.message&event_deltas[]=agent.thinking
```

Keep in mind that the opt-in applies to one stream connection, not to the session as a whole. A second connection to the same session gets previews only if its own request includes the parameter.